A request that fetches one memory from a Claude API memory store can carry a version string, an array of `AnthropicBeta` values, and a workspace ID string in its headers. The header names are `anthropic-version`, `anthropic-beta`, and `anthropic-workspace-id`, respectively. All three are optional headers of the beta endpoint called Retrieve a Memory.